A cleanup script can leave a Claude Enterprise member with no cap on spending at all. This happens when the member's only limit is a per-user override and no group, seat tier or organization default applies to them. Where an inherited limit does exist, removing the override simply restores it. Both results come from the same Spend Limits API call, `DELETE /v1/organizations/spend_limits/{spend_limit_id}`.